**An arrangement covers features, not the entire Claude API**

Having a data arrangement with Anthropic does not by itself tell a developer whether a given Claude API feature is included. Each feature has its own status under each arrangement, so the status has to be looked up before the feature is adopted. The place to look is the feature eligibility table. It lists the covered features for all three arrangements that Anthropic offers: HIPAA readiness, legacy zero data retention (Legacy ZDR), and the beta Enterprise Frontier Safeguards (EFS ZDR).